**Q: Are secrets handled the same way for webhooks and vaults on Claude Platform on AWS? I want to export both configurations, secrets included, using read permissions.**

They are handled the same way, and your export will come back without the secrets. Webhook signing secrets and the secret fields of vault credentials are both write-only on Claude Platform on AWS. The AWS IAM action `aws-external-anthropic:GetWebhook` authorizes `GET /v1/webhooks/{id}`, and that call returns webhook metadata with no signing secret in it. The action `aws-external-anthropic:GetVault` lets a principal read a vault and the credentials inside it, but a credential's secret fields are never part of what it returns. Plan the export around metadata only, since neither read action hands a secret back.